The test that Dmitri wrote for his Claude Code policy mod crashes on its first line of real work, a simulated `Bash` call, before any of his checks run. A policy mod is one an organization lists in `prependPlugins` so that it can refuse other mods before they load, and he had expected the refused mod to go missing quietly.

The exception is the refusal itself. The Claude Code test kit (`claude-code/testing`) loads every mod at the test's first call on `$`, the object a test uses to fire events. When the policy mod stops another mod, that first call throws:

```typescript
await $.tool.call({ tool: 'Bash', command: 'ls' })
```

The error message names both mods. With the example `acme-guard` policy stopping a mod called `runner`, it starts `runner: hooks module left out by acme-guard` on Claude Code v2.1.326 or later, while earlier versions say "refused". Dmitri catches the error and asserts on its message.